An organization's admin can switch MCP servers off in the Console. After that, a Claude API request is unable to use `mcp_servers`, and the API reports the problem with a 403 status. In the beta reference, the code for this error is `organization_mcp_servers_disabled`, and the type of its details object is `BetaOrganizationMCPServersDisabledErrorDetails`.